Some Google Ads search terms cost money and bring no conversions. From Claude, a user can have those terms found and then added as negative keywords (exclusions that keep ads off those searches), with the push waiting on the user's confirmation. This is the job of the `/search-terms` command, part of the Windsor.ai for Paid Media plugin from Windsor.ai.